An "Edit invitation" button appears in the mockups for a law firm's staffing tool. A paralegal was invited to the firm's Claude Enterprise (claude.ai) organization as a standard member, and her supervisor now wants her permissions to come from her team's groups instead.

With the Admin API, changing the role or email address on an unanswered invitation takes two steps behind that button. First withdraw the invite with `DELETE /v1/organizations/invites/{invite_id}`. Then create a replacement with `POST /v1/organizations/invites`, which sends a new invitation email.

Withdrawal works only while the invite is `pending`, meaning it has been neither accepted nor expired, so the tool should show the button only in that state. Both calls need the `write:members` scope. Since this replacement assigns the `managed` role, whose permissions come from groups' custom roles, the key also needs `write:rbac_groups`.